The `rbac_group_id` and `user_id` filters on the Claude API's beta Get Connector Usage endpoint (`GET /v1/organizations/analytics/connectors`; Claude Enterprise plan, `read:analytics` scope) select people. `rbac_group_id` accepts the tagged id (`rbac_group_...`, as emitted in responses and by the spend-limits API) or a bare group UUID. It uses time-of-usage attribution, matching users who held the group at any point during each covered UTC day. `user_id` takes a tagged user id (`user_...`) as emitted in responses.

```
filter[]=rbac_group_id:{id}
```